# Worked example: tracing one team through the Claude apps gateway

An administrator wants Claude Code traces from the platform team and from nobody else, with the Claude apps gateway relaying them.

First comes a destination. Entries under `telemetry.forward_to` receive only metrics unless told otherwise, and each entry opts into `metrics`, `logs`, and `traces` separately:

```yaml
telemetry:
  forward_to:
    - url: https://otel-collector.internal.example.com
      traces: true
```

Unlike metrics, which are aggregate counters, traces and logs can include full Bash commands, tool inputs, and file paths, so the destination needs access controls and a retention policy fit for that data.

With `listen.public_url` also set, the gateway pushes an exporter selector per signal to clients: `otlp` where at least one destination enables the signal, `none` elsewhere. Here `OTEL_TRACES_EXPORTER` becomes `otlp` and `OTEL_LOGS_EXPORTER` becomes `none`. Gateway servers running Claude Code before v2.1.265 pushed `otlp` for all three, `OTEL_METRICS_EXPORTER` included, regardless of opt-in.

Clients need one more variable that the gateway never pushes. The administrator adds it to the `env` block of the platform team's managed policy:

```yaml
cli:
  env:
    CLAUDE_CODE_ENHANCED_TELEMETRY_BETA: "1"
```

Team members approve it in the security approval dialog that the pushed endpoint already brings up.

The variable stays out of the `match: {}` catch-all policy as `1`, because policies that leave it unset inherit the catch-all's value. For other groups, the administrator writes `0` in their policies, which stops their clients from sending traces even when a developer sets the variable locally.